"Would our catalog server honor a token that was addressed to somebody else?" asks the developer of a public library's book-ordering agents. She wonders whether she needs a second server to find out.

A settings change covers it. Her agents run in a self-hosted Claude Managed Agents deployment, and Keycloak accepts its workload authorization grants. Each client scope in the realm has an **Audience** mapper holding the MCP server's URL in **Included Custom Audience**. Change that URL in every scope's mapper, then have the test agent call a tool from a new session with a vault credential that has every scope. The session's deployment log must have `did not accept`.

Among the tests for accepting grants, this URL change covers the one with another audience. Undo it and confirm that the same call works. The change can stop any agent while it is in place.